Reading a Plugin version from a child organization, rather than from the organization where the key was created, is possible in the Claude API's Plugins API (Claude Enterprise only). The key needs the `read:org_audit` or `read:compliance_org_data` scope and must have been created for all linked organizations of the parent. The request identifies the child by UUID or by an ID beginning with `org_`. That identifier goes in `organization_id`, the optional query parameter of the Get Plugin Version endpoint, `GET /v1/organizations/plugins/{plugin_id}/versions/{version}`.